A schema for an observatory's viewing log came back from the Claude API with a 400 error because it contained `oneOf`. The developer's idea for getting around this was to stop asking for a schema-shaped reply and move the identical schema onto a tool marked `strict: true`.

That move changes nothing. On Claude Platform, JSON outputs (a reply that follows a schema) and strict tool use (tool inputs that follow a schema) both accept standard JSON Schema under one common set of limitations. A feature that structured outputs refuse in one place is refused in the other. The real fix is in the schema: replace `oneOf` with `anyOf`, and the corrected version serves either path. Before reusing it on other models, the developer should remember that some of the rules and limits are different on Claude 5.5 and earlier models.